The Mapbox connector's Claude marketplace listing names a store locator as one thing that users can build with Claude and live Mapbox data. In the listing's description, the locator maps each location together with its 10-minute drive area. Customers can search any address, and the locator finds the location that is closest to it.